To shorten a rollout checklist, the developer of a publisher's internal style-guide assistant is striking out anything that isn't mandatory. Three items for Anthropic's safeguards remain: get access, bring a bucket, bring a key.

On Claude Platform on AWS, Enterprise Frontier Safeguards (EFS, in beta) lets her strike just one. Access for the organization and customer-owned storage are both needed, while the customer-managed key is optional. Keeping the key on the list is a real decision, because attaching it is permanent. It also turns off some features, and it can permanently turn on Access Transparency, which records Anthropic personnel access to the data it covers. She should review what changes with a key before an Organization Admin attaches one to the workspace.